**No SDK, plain HTTP. What goes in the Claude Messages API body to get schema-shaped JSON?**

Send a `POST` to `https://api.anthropic.com/v1/messages` and put your schema in `output_config.format`, with `type` set to `"json_schema"`. This is JSON outputs, part of structured outputs.

```json
{
  "model": "claude-opus-5-6",
  "max_tokens": 1024,
  "messages": [
    {"role": "user", "content": "Extract the name and email: John Smith (john@example.com)"}
  ],
  "output_config": {
    "format": {
      "type": "json_schema",
      "schema": {
        "type": "object",
        "properties": {
          "name": {"type": "string"},
          "email": {"type": "string"}
        },
        "required": ["name", "email"],
        "additionalProperties": false
      }
    }
  }
}
```

Read the JSON from the response's text content block. Should you adopt an SDK later, its helpers set `output_config.format` for you and parse the response into your own type.